Tomasz, a freelance developer, is wiring up a silent meeting note-taker for a client and is unsure which string to sign, and with which secret, when his bot introduces itself to Zoom.

In the Zoom plugin's RTMS (Real-Time Media Streams) bot example, the handshake on the signaling WebSocket carries an HMAC-SHA256 signature encoded as hex. The signed message is the timestamp, a colon and the session key. The timestamp is `Date.now()`, the session key comes from the `meeting.rtms_started` webhook, and the HMAC key is `WEBHOOK_SECRET_TOKEN`:

```javascript
const timestamp = Date.now();
const message = `${timestamp}:${sessionKey}`;
const signature = crypto
    .createHmac('sha256', WEBHOOK_SECRET_TOKEN)
    .update(message)
    .digest('hex');
```

The example uses the same secret to verify incoming webhooks, but that check signs a different string, `v0:${timestamp}:${JSON.stringify(body)}`. Tomasz keeps the two formats separate.